**What can I actually link to my Anthropic organization? I'm new to this and assumed it was an AWS-only thing.**

It works across three clouds. A linked cloud account is an AWS account, a Google Cloud project, or an Azure subscription that you've proved you administer, so that the Anthropic programs your organization is approved for can apply there.

Each kind of link covers its own set of Claude platforms in that account:

| What you link | Platforms covered |
| --- | --- |
| AWS account | Amazon Bedrock and Claude Platform on AWS |
| Google Cloud project | Claude Models on Google Cloud (Anthropic managed) and Claude Models on Google Cloud (Google managed) |
| Azure subscription | Claude in Microsoft Foundry |

Linking doesn't approve anything. Your organization still needs approval for each program, and a link can't make a program work on a platform that doesn't offer it.